**Telling the Zoom Contact Center SDK about iOS app state changes**

When an iOS app becomes active, is about to resign active, enters the background or is about to terminate, it passes that event on to the Zoom Contact Center SDK. From `applicationDidBecomeActive` it forwards to `appDidBecomeActive`, and from `applicationWillResignActive` to `appWillResignActive`. `applicationDidEnterBackground` goes to `appDidEnterBackgroud`, which is the spelling used in the Zoom plugin's reference, while `applicationWillTerminate` goes to `appWillTerminate`. The contact-center skill of the Zoom plugin for Claude, in `anthropics/knowledge-work-plugins`, files these four forwards under the heading "Lifecycle Bridging".